On Friday, a grant writer at a food bank drafts half an application with an agent, then goes home. The app's developer has been starting over each Monday and pasting the old exchange in as a long first message.

That workaround isn't needed with Claude Managed Agents (beta), because sessions persist between interactions. Store the session's ID when you create it. To pick up an idle session later, send it a new `user.message` event, exactly as you would for any other turn. In Python, with the saved ID in `stored_session_id`:

```python
client.beta.sessions.events.send(
    stored_session_id,
    events=[
        {
            "type": "user.message",
            "content": [
                {"type": "text", "text": "Continue with the budget narrative."},
            ],
        },
    ],
)
```

To watch the reply, open the event stream before sending, since a stream delivers only events emitted after it opens. One exception applies: no event resumes a session paused with `budget_reached`. Remove the budget or raise it above the consumed list cost instead.